**Q: We're on a Team plan. Do I need anyone's sign-off before Claude Code can send files to our connectors? And will leaving that off also stop uploads to Gmail?**

You need an Owner. On Team and Enterprise plans, the beta file transfer feature also depends on the **File uploads to connectors** setting, which an Owner turns on at **Organization settings > Connectors** (https://claude.ai/admin-settings/connectors). Some organizations can't use file transfers, and an Owner there may be unable to enable the setting.

Leaving it off won't stop Gmail uploads. This setting gives an Owner no way to block uploads to Google Drive, Gmail or Microsoft 365, which use their own file tools.